The SDK toolsets are the way to run the browser use tool or the computer use tool with the Anthropic Python SDK. They are part of what the SDK offers for tool use, also known as function calling. That support also includes helpers such as the `@beta_tool` decorator, which defines tools from pure Python functions.